**Error codes of List Models**

List Models (`GET /v1/models`) in the beta Claude API has two named error codes:

- `claude_code_key_creator_not_member`, HTTP status 400
- `organization_on_hold`, HTTP status 400

Each code arrives as the value of `error.details.error_code` in the response body. These two are not the only failures possible, because this endpoint, like any method in the API, can also return the general HTTP errors.